# Design note: invariants for a stock-lookup agent with adaptive thinking

**Scope.** A Python SDK agent on the Claude API answers stock questions with `claude-opus-5-6`. A turn is the series of requests between one user question and its answer.

**Core loop.**

```python
client = anthropic.Anthropic()
RECORDS = {"SUP-2": "lead time: 4 weeks, minimum order: 200 units"}
SYSTEM = "After each tool result, reflect on what it shows and plan your next step before you act."
get_record = {
    "name": "get_record",
    "description": "Get a product or supplier record by ID.",
    "input_schema": {
        "type": "object",
        "properties": {"id": {"type": "string"}},
        "required": ["id"],
    },
}
messages = [{"role": "user", "content": "What is the lead time for SUP-2?"}]

while True:
    response = client.messages.create(
        model="claude-opus-5-6",
        max_tokens=16000,
        thinking={"type": "adaptive", "display": "summarized"},
        system=SYSTEM,
        tools=[get_record],
        messages=messages,
    )
    messages.append({"role": "assistant", "content": response.content})
    if response.stop_reason != "tool_use":
        break
    messages.append({"role": "user", "content": [
        {
            "type": "tool_result",
            "tool_use_id": block.id,
            "content": RECORDS.get(str(block.input["id"]), "Not found"),
        }
        for block in response.content
        if block.type == "tool_use"
    ]})
```

Each pass stores the assistant's content, leaves when the stop reason is anything but `tool_use`, and otherwise answers every tool call with one `tool_result` in a single user message.

**Invariants.** Every agent with thinking needs these three.

1. Blocks are selected by `type`, as the `tool_use` filter does.
2. `response.content` goes back complete, with its thinking blocks. Edited or rebuilt thinking blocks get a 400 error from the API.
3. `messages` is append-only. Preserved thinking links each block to everything ahead of it, so no component may edit earlier entries.

**Open items before production.** The `break` treats all other stop reasons alike, so a response that stopped on `max_tokens` exits the same way as a finished answer and needs its own handling. `while True` also has no ceiling, so the number of requests in a turn needs a limit.